**How to search for competitors in asset-comps enumeration**

Enumeration is the first phase of asset-comps, a skill in Anthropic's anthropics/life-sciences repository that lists the competitors of a subject drug asset. SOC below means standard of care.

1. Start from licensed data if the user has it, since it is the preferred starting point for pipeline and competitor data.
2. Search the trial registry, the primary source, by indication and page through all results. Add sponsor searches for known players.
3. Use ChEMBL for target and mechanism enumeration, covering the subject's target and related pathway targets.
4. Go beyond ClinicalTrials.gov. Try the WHO ICTRP search portal, which pools national and regional registries, then the EU's CTIS, China's CDE drug trial platform (chinadrugtrials.org.cn) and ChiCTR, or Japan's jRCT. For products approved only outside the US, check EMA, Japan's PMDA, China's NMPA or the sponsor's own announcement. Reach each site through a search and use the address returned; don't build URLs. A site that can't be reached or read goes in `anomaly_flags` and doesn't count as searched.
5. Look for private and academic programs in conference abstracts, sponsor pipeline pages and recent review articles, because these sponsors often have no public filings. Record regional code names of a partnered molecule as `aliases` so it is counted once, and look for SOC generics and biosimilars that could arrive before the subject's likely launch.
6. Fill gaps with web queries such as "[indication] discontinued program", "[target] trial terminated" and "[indication] treatment guidelines".
7. Cross-validate with "[indication] competitive landscape [current year]" and "[target] pipeline". Saturation requires that these return no new names, that multiple strategies were tried, and that the full landscape is covered.